Kwame inherited a log full of long identifiers from a colleague's plugin upload job, with no labels to say what each one refers to.

The job calls Create Plugin in the Plugins API (`POST /v1/organizations/plugins`), and the prefixes in the endpoint's example response help him sort the values:

- `id`, the Plugin: `plugin_01JyHfbRkZvD1gW7oTqXc3Ne`
- `latest_version_id`, the newest version: `pluginver_01KaZmQpRsTuVwXyZ2b4c6d8`
- `served_version_id`, the version claude.ai serves to members: `pluginver_01K9wPcHd4Rm2Tx8Vq6Ln3Sb`
- `marketplace_id`, the marketplace the Plugin lives in: `marketplace_01HxQ3v9KpZ2mTn8RwLc4Ys7`
- `user_id` inside `created_by`, the creator: `user_01WxYzAbCdEfGhJkMnPqRsTu`

Both version fields begin with `pluginver_` in the example, so the prefix alone does not tell Kwame which of the two he is reading. A creator can also be an Admin API key, shown with `api_key_id` and no `user_id`.

The Plugins API is restricted to Claude Enterprise organizations, excluding Claude Platform (Claude Console) organizations and those with HIPAA readiness enabled.